The Anthropic account team is an organization's point of contact for enablement questions about Covered Models, the Claude models Anthropic designates for additional safeguards. It takes inquiries on three subjects: limited-availability models, grants, and Anthropic's security and privacy controls. The limited-availability Covered Models are Claude Mythos 5.2, Claude Mythos 5.1, and Claude Mythos 5, which are open only to approved partners.